No customer name and no customer list travel to Anthropic when a platform determines who qualifies for Enterprise Frontier Safeguards (EFS). The comparison with Anthropic's eligibility list happens on systems that belong to the platform. A team that prefers its own tooling can implement the rules given in the matching script's instructions, and otherwise it runs the matching script itself. This local match is the EFS eligibility check.